Why can't a single Terraform run create a Claude Platform workspace and put a Managed Agents agent in it? The beta `anthropics/anthropic` provider signs in before it plans, and the credential it signs in with decides the workspace. The fix is a split. One configuration creates the workspace, and another manages the Managed Agents resources using a credential for that workspace. To make the second one halt when its credential acts in a different workspace, set `workspace_id` in its provider block.